# Design note: limiting damage from edits to an Anthropic Terraform provider configuration

**Context.** Our configuration manages workspaces, service accounts, federation rules and encryption keys through the Anthropic Terraform provider. Small edits can archive a resource or commit us to something permanent. This note records how we handle those edits.

**Address changes and hand-offs.** When a resource gets a new Terraform address, we write a `moved` block. When Terraform should stop managing a resource that must stay alive, we write a `removed` block:

```hcl
removed {
  from = anthropic_workspace.research

  lifecycle {
    destroy = false
  }
}
```

Anything that a wrong plan must never archive carries `lifecycle { prevent_destroy = true }`.

**Service account names.** Editing the name isn't an in-place change, because the provider replaces the account. For an account that a federation rule targets, we add `lifecycle { create_before_destroy = true }`, so that the new account exists and the rule is updated before the old account is archived. The order of work is:

1. Add the lifecycle setting.
2. Apply `deletion_protection = false` as the only change.
3. Apply the new name.
4. Apply `deletion_protection = true`.

**Encryption keys.** We treat attaching a key as final. A workspace can't drop its key or swap it for another, and the `provider_config` of an `anthropic_external_key` resource is frozen as soon as one workspace uses the key. A request to change keys therefore becomes a request for a new workspace, created with the new key. Reviewers confirm the key before approving an attachment.